Seeing what a monument or neighborhood looks like before going there calls for images in the trip plan, not text alone. Small pictures at the main stops, each tied to a fuller gallery, serve that purpose. To get them in an itinerary that Claude is producing, a user tells Claude, "Include small thumbnail images at key locations with links to photo galleries."